A developer building an internal dashboard adds what she takes to be input and output tokens and gets about 460,000, while the total beside them is over six million.

Usage rows from the Claude for Government Analytics API (beta) split input three ways. `uncached_input_tokens` were neither read from nor written to the prompt cache. `cache_creation` holds cache writes, divided into 5-minute and 1-hour writes. `cache_read_input_tokens` were read from the cache. `output_tokens` are what Claude generated. `total_tokens` is input and output together, including cache reads and writes.

```json
"uncached_input_tokens": 297877,
"cache_creation": {
  "ephemeral_1h_input_tokens": 0,
  "ephemeral_5m_input_tokens": 458327
},
"cache_read_input_tokens": 5718706,
"output_tokens": 166493,
"total_tokens": 6641403
```

She had summed only uncached input and output. Adding the cache writes and cache reads brings her to 6,641,403.